What a Managed Agents thread on Amazon Bedrock has consumed is shown per thread in the sample response of List Session Threads (Claude API, beta Managed Agents API). Token counts appear as `input_tokens`, `output_tokens` and `cache_read_input_tokens`, with `cache_creation` split into `ephemeral_1h_input_tokens` and `ephemeral_5m_input_tokens`. Web requests are counted under `server_tool_use` as `web_fetch_requests` and `web_search_requests`. There is also `active_seconds`, and a `list_cost` holding a string `amount` and a `currency` such as `"USD"`. The object that gathers these fields is named `usage`.